A platform engineer is chasing an odd failure in Claude Code sessions. Her team already collects OpenTelemetry logs, and she needs to see exactly what was sent to the API and exactly what came back.

Claude Code 2.1.111 added an environment variable for this kind of investigation, `OTEL_LOG_RAW_API_BODIES`. It makes Claude Code emit the full API request bodies and the full API response bodies as OpenTelemetry log events. Its stated purpose is debugging.

She sets `OTEL_LOG_RAW_API_BODIES` in the environment that launches Claude Code, reproduces the failure, and reads the resulting log events. Both directions are covered and the bodies are complete, so she can compare a request with the response it received.